**How to Set Up the Salesforce Development Plugin for Claude Code**

The Salesforce Development plugin, listed in the Claude marketplace, needs a few tools and an authorized org before first use.

1. Install the prerequisites: the Salesforce CLI, Node.js LTS, and Python 3.8+.
2. Authorize your Salesforce org:

```
sf org login web
```

3. Install the plugin.
4. Open a Salesforce DX project in Claude Code. The plugin auto-detects your environment and injects org context, then assists through validated skills, the Salesforce CLI and Salesforce-hosted MCP servers.
5. Describe what you want in natural language. The listing says there are no slash commands to memorize and offers prompts such as "Generate a custom object Project__c with fields for Name, Status, Due Date, and Owner".

**Starting a new project.** The `dx-project-create` skill scaffolds a Salesforce DX project from any template: standard, empty, analytics, agent, or a React/Angular UI-bundle app. It sets the project up end-to-end, which includes connecting an org.

**Working with scratch orgs.** The `dx-org-manage` skill creates, lists, displays, resumes and deletes them. It also creates org snapshots and opens orgs in the browser.

**Checking or changing the connection.** Run `/org` to see the connected org's alias, edition, API version, instance URL and username. Use `/login` to authenticate to a new org through the browser; it uses `sf org login web` and can optionally make that org the project's default target. To sign out of one org or all of them, run `/logout`, which uses `sf org logout` and confirms before the destructive action.